**Q: If a filing shows `current` in the entity-compliance tracker, that just means it isn't late yet, correct?**

Not quite; `current` is narrower than that. In the tracker kept by the entity-compliance skill of Anthropic's claude-for-legal corporate-legal plugin, `current` means the filing has been made for the current period and nothing is due within 90 days. A filing that isn't late but falls due inside that window gets a different label. The four status values are:

- `current`: filed for the current period, nothing due within 90 days.
- `due_soon`: due within 90 days.
- `overdue`: past the due date with no filed date recorded.
- `unknown`: no information, so it needs manual confirmation.

Note that `overdue` turns on what the tracker has recorded: the date has passed and no filed date appears for it.